**Targeting a single revision**

While reviewing a build pipeline at a game studio, Oksana finds that one revision of a skill was added by mistake. She needs to inspect that revision and then remove it, and she wants her request to address the revision and not the skill as a whole.

The Claude platform's Skills API addresses one version with two path values, the skill's ID and the version:

```
GET    /v1/skills/{skill_id}/versions/{version}
DELETE /v1/skills/{skill_id}/versions/{version}
```

The **GET** form is Get Skill Version, which she uses to retrieve it. The **DELETE** form is Delete Skill Version. Oksana fills in both `{skill_id}` and `{version}` for either call. She should check the full path before sending DELETE, since the shorter request `DELETE /v1/skills/{skill_id}` is a different operation, Delete Skill.